**Authorization of MCP state handles**

A state handle, the string a Model Context Protocol (MCP) tool returns so later calls can reach server-side state, plays a different role depending on the server. On an authenticated server it is a name, not a capability, so the server should validate the caller's authorization against the handle on every call. On an unauthenticated server it is necessarily a bearer token, and it should be generated with sufficient entropy (a UUIDv4, for example) and given a bounded lifetime. This is non-normative guidance in specification version 2026-07-28.